`response_inclusion` affects the shape of a Claude API response, not its token usage. On the web search tool (`web_search_20260318` or later), the value `"excluded"` removes nested `server_tool_use` and result block pairs that a completed code execution call in the same response consumed. Token counts stay the same because Claude reads the output of the code, and those nested blocks were not what it read.